Executor choice changes how often the advisor tool gets used. In this beta Claude API feature, a faster executor model consults a stronger advisor model mid-generation. Opus executors, described by Anthropic as a family rather than by version, typically call the advisor at an appropriate rate with no extra prompting. Claude Haiku 4.5 reads the default advisor guidance conservatively. Its low call rate is right for research and lookup workloads, but on coding workloads it gives up quality.